Among its key features, the MongoDB Atlas plugin for Claude lists "Query and manage data". This feature has three parts. On the read side, the plugin runs finds, aggregations and counts. For changing data, it can insert, update or delete documents. For structure, it can create collections and indexes. The plugin is offered in the Claude marketplace, and users request these operations from Claude in natural language.